**Security sign-off questions for a self-hosted Claude Managed Agents rollback**

Rolling back puts the pre-upgrade configuration files into service again, and those files can restore access that was withdrawn later. An approver can ask the operator the following before the old release starts.

1. **Does the deployment use workload authorization grants?** If so, the operator should have read the rollback rules for grants. A rollback can lose the grants' credentials or bring back removed access.
2. **Does `auth.issuers` in the old files equal its current value?** This setting lists the sign-in issuers. If it isn't replaced, one person might be able to pass as another.
3. **Has withdrawn access been withdrawn again?** Anything that the new files don't allow, such as a group's role or an allowed host, must come out of the old files.
4. **Are credentials current?** Each one replaced during or after the upgrade needs updating.
5. **Was the egress gateway switched on after the upgrade?** Then the old files need it on too. Otherwise, sandboxes regain their earlier network access.
6. **Is the target 0.18.0 or earlier?** Editing files isn't enough for these releases. They disregard an environment's own host list and any changes to what a role may do, so a firewall or identity provider has to enforce those limits. They also query an operator's own authorization service about whole resources only, such as a memory store. A rule that blocks part of a resource must block all of it before the rollback.

An approver can also ask why the rollback is needed. It suits an upgrade that caused a problem the team can't fix. When the upgrade itself failed, troubleshooting comes first, because finishing it might be possible.